`betas` is an optional argument, of type List of String, on the `anthropic_beta_bedrock_memory` data source in the Anthropic Terraform provider. Its entries are values to send in the `anthropic-beta` header. They are added to two other sources of header values: `managed-agents-2026-04-01`, which is always sent, and the `betas` set on the provider itself. The data source reads a memory, a text document at a path inside a memory store.